# How to configure Claude's web search tool in three passes

**Pass 1: pick a version that the deployment offers.** The versions are `web_search_20250305` (basic search), `web_search_20260209` (adds dynamic filtering, where Claude runs code to filter results before they reach the context window) and `web_search_20260318` (adds response inclusion control). Microsoft Foundry shows why the deployment matters. On Foundry hosted on Azure, the Messages API offers the basic `web_search_20250305` tool alone, with no dynamic filtering. For Foundry hosted on Anthropic, the availability listing gives Messages API support on all models and omits that restriction.

**Pass 2: learn what the version means for data handling.** Web search on the `/v1/messages` endpoint with a `web_search` tool is eligible for HIPAA readiness. It is also eligible for zero data retention (ZDR), subject to the restrictions on Covered Models, and the real-time search results come back in the API response. The versions from `web_search_20260209` onward are the exception: dynamic filtering leaves them ineligible by default for Legacy ZDR, EFS ZDR and HIPAA readiness. Setting `"allowed_callers": ["direct"]` on the tool turns dynamic filtering off.

**Pass 3: place each setting where the product reads it.** In a Messages API request, the `web_search` tool itself holds domain lists, `user_location` and `max_uses`. In Managed Agents, domain lists and `user_location` belong on the `web_search` entry of the agent toolset. Three options have no Managed Agents counterpart for web search: `max_uses`, `citations` and `cache_control`. A configuration shared between the two products should keep those three out of its Managed Agents half. Keep domain lists to a reasonable length as well, since a long domain filter list is the typical cause of the `request_too_large` error code.